`INC-2001.md` is a file in Anthropic's On-Call Kit repository on GitHub (anthropics/oncall-kit), stored at `test-fixtures/corpus/threads/INC-2001.md`. It contains a made-up chat thread from a continuous integration (CI) on-call channel, in which Jordan Lee reports a problem and Priya Shah investigates it. The heading marks the content as invented:

```
# INC-2001 — 2026-05-04 (FICTIONAL — test fixture)
```

The file is one of the fictional incident threads that the kit includes as test fixtures, so the incident it describes is not a record of a real event.